A freelance developer maintains one server that handles live media for two clients, one holding regular Zoom meetings and the other using Zoom's Video SDK. He would like a single piece of signing code instead of two branches.

The obstacle in Zoom RTMS is that the products identify a call differently: meeting payloads carry `meeting_uuid`, while Video SDK payloads carry `session_id`. The troubleshooting guide in the partner-built Zoom plugin of Anthropic's knowledge-work-plugins repository picks whichever is present and passes it to the signature function with the clientId, streamId and clientSecret:

```javascript
// Extract the correct ID based on product
const idValue = payload.meeting_uuid || payload.session_id;
const signature = generateSignature(clientId, idValue, streamId, clientSecret);
```

The credentials still depend on the product. For the Video SDK client, `clientId` is the SDK Key and `clientSecret` is the SDK Secret.